`budget_tokens` is rejected by Claude Opus 5: request code that sends it receives a 400 error. In an example run against a support-desk project, Claude Code's `/claude-api prompt-audit` command listed 10 findings and put this one first:

```text
1. budget_tokens returns a 400 on Opus 5 (support_agent.py:10). This code
   does not run against its own target model. Everything else here is
   quality; this one is an outage.
```

The other findings concerned quality, while this one meant the code could not run on the model it targeted.